**`prepareCompleted` and step outputs in claude-code-action**

`prepareCompleted` is what the catch block in `run.ts`, the entrypoint of Claude Code Action, uses to tell prepare failures apart from execution failures. The tracking comment shows a different message for each kind. Another detail that the anthropics/claude-code-action CLAUDE.md flags concerns `action.yml`: outputs such as `execution_file`, `branch_name` and `github_token` reference `steps.run.outputs.*`. Anyone who renames that step ID has to update the outputs section of `action.yml` too.